Ctrl-C is how the developer of a genealogy research agent stops the Python process that runs its tools, often while the agent is still updating its notes on a family tree. He wants those notes saved before the program exits.

In a `self_hosted` Claude Managed Agents environment, memory store contents are copied into the sandbox and changes sync back to Anthropic. `EnvironmentWorker`, the Python SDK class that executes the tools, should be stopped by cancelling its task, never by killing the process. On cancellation it stops the in-flight work item and uploads changed memory files. Routing both SIGINT and SIGTERM to `task.cancel` achieves this:

```python
import asyncio
import contextlib
import signal
from anthropic.lib.environments import EnvironmentWorker


async def serve(worker: EnvironmentWorker) -> None:
    task = asyncio.create_task(worker.run())
    loop = asyncio.get_running_loop()
    for signum in (signal.SIGINT, signal.SIGTERM):
        loop.add_signal_handler(signum, task.cancel)
    with contextlib.suppress(asyncio.CancelledError):
        await task
```